A product manager at a software reseller is designing an onboarding screen. One step needs a link that takes her customer to a verification page, and she has found two similar calls in the Claude API beta.

Both act on a user profile, the record that registers one end customer, and both create a link to the Verification Portal:

```
POST /v1/user_profiles/{user_profile_id}/enrollment_url
POST /v1/user_profiles/{user_profile_id}/action_urls
```

The first, Create Enrollment URL, creates a link that sends the profile's end customer to the Verification Portal from Claude Platform on AWS. The second, Create Action URL, creates a link that sends the profile's end customer to the Verification Portal, and its description has no mention of AWS. She notes for her developers that the first path ends in the singular `enrollment_url` and the second in the plural `action_urls`.